**Deciding about outside collaborators while adding a Slack channel**

Marcus is an owner who manages Claude Tag, which brings Claude into his agency's Slack. He is setting up a channel where freelance illustrators take part as guests, and he wants to settle how guests are handled at the moment he adds the channel.

The choice sits on the form itself. In Claude Code 2.1.274 (September 17, 2026), Claude Tag added a Guests setting to two forms in its admin settings: Add channel and Add workspace. Owners can pick one of four values up front:

- Inherit
- Allow
- Channel only
- Restrict

Marcus opens Claude Tag admin settings, starts the Add channel form, and selects a Guests value before finishing. When the agency later connects a second Slack workspace, the Add workspace form gives him the same four options.